**An error mid-run, and the run is still open**

Seeing an error from a dynamic workflow run tempts a developer to strike that run from the list of active ones. In Claude Managed Agents (beta) that would be wrong, because exactly one event opens a run and exactly one closes it. The Python SDK branches below are all the bookkeeping needed, and `workflow_run.error` has no branch among them because the run survives it.

```python
match event.type:
    case "workflow_run.created":
        open_runs.add(event.workflow_run_id)
    case "workflow_run.status_ended":
        open_runs.discard(event.workflow_run_id)
```